**Q: When does the tool loop in the Kotlin MCP client stop? Can I drop the turn limit?**

The loop in the Model Context Protocol (MCP) Kotlin tutorial client ends in one of two ways: Claude answers without any `tool_use` blocks (its requests to run tools), or the constant `MAX_TOOL_TURNS` is reached. Keep the cap in place, so that a run that keeps requesting tools stops with a visible message. In the abridged `processQuery` code below, `toolUses` holds the requested calls and `wantsTools` is true when the last response still asked for tools.

```kotlin
repeat(MAX_TOOL_TURNS) {
    // collect tool_use blocks into toolUses
    if (toolUses.isEmpty()) return finalText.joinToString("\n")
    // run the tools, send the results, get the next response
}
// check the last response for tool_use blocks
if (wantsTools) finalText.add("[Stopped after $MAX_TOOL_TURNS tool-use turns]")
```